Must a cluster expose its issuer publicly to use Claude API Workload Identity Federation (WIF)? No. An address like `https://kubernetes.default.svc.cluster.local` cannot be reached from the public internet, yet it works as `issuer_url` when Anthropic already has the keys. In that arrangement the URL is only compared with the token's `iss` claim, and Anthropic makes no attempt to contact it. The setting is the `inline` JWKS source, whose keys you refresh after any signing key rotation.

```json
"jwks": { "type": "inline", "keys": [{ "kty": "RSA", "kid": "...", "n": "...", "e": "AQAB" }] }
```